**Where a Slack workspace's Claude Tag settings come from**

The Anthropic Terraform provider, which is public beta software, includes a data source named `anthropic_beta_claude_tag_slack_workspaces`. It returns a list called `items`, in which each entry describes a Slack workspace set up for Claude Tag. Every entry carries `settings`, the values themselves, and `sources`, a read-only attribute that names the settings level each value comes from.

The `sources` attribute has six members, one for each setting: `enabled`, `environment_id`, `guest_policy`, `instructions`, `model` and `reply_mode`.

For `enabled` (whether Claude is on) and `environment_id` (the environment or self-hosted runner pool that Claude's sessions run in), the nearest level that sets the value decides. Both `items.sources.enabled` and `items.sources.environment_id` describe the level through the same six read-only nested attributes: `default`, `slack_channel`, `slack_default`, `slack_grid_channel`, `slack_parent_channel` and `slack_workspace`.

Instructions follow another rule, because they add up. The text of every level that sets them is joined, so several levels can contribute at once. `items.sources.instructions` is accordingly an Attributes List, the only list among the six members. It names every level that contributes text, broadest first, in the order in which the text is joined. When no level contributes, the list is empty.

The `reply_mode` member has a rule of its own. It names the channel when the channel stores a reply mode. If the data source is read with `include_inherited=true` and no mode is stored, `items.sources.reply_mode` is `default`.